**Q: Courtroom5 plugin for Claude: three tools, all 50 states. Correct?**

Correct. The Courtroom5 listing in the Claude marketplace names three tools and says that they cover serious civil matters across all 50 US states:

- `case_intake_assessment` identifies viable claims and first steps.
- `deadline_calculator` returns procedural deadlines and the consequences of missing them, by state and court level.
- `next_step_guidance` gives guidance to users who are mid-litigation.

The listing calls all three tools "jurisdiction-aware." Two limits are built into that description: the matters are civil ones, described as serious, and the geographic coverage is the 50 US states. Courtroom5 offers the tools to self-represented litigants, people who appear in court without an attorney.